Priya runs IT for a small architecture firm and is hooking Claude up to the firm's OAuth server. She has the token address in hand, but one field asks for an issuer and she isn't sure whether she can skip it.

She can. In Claude Tag, the **Connect an authorization server** dialog on the **Federated agent access** page accepts an empty **Issuer URL** field. With the field cleared, the token endpoint becomes the token's audience, meaning the value that names the server the token is for. An endpoint of `https://auth.example.com/oauth2/token` would then serve as the audience itself.

If Priya fills the field in, it should hold the issuer identifier that her authorization server uses, as an HTTPS URL on the token endpoint's host, for example `https://auth.example.com`. Making the connection takes an organization Owner or an admin with full Claude Tag management permission.